Halfway through a long sync, a stock-photo tagging service saves its place in a Claude API list and shuts down for a deploy. That same deploy flips a config value so the sync reads in descending order. On restart, the job sends the saved position along with the new direction.

That combination is invalid. On Claude API list endpoints that support sorting, the `order` query parameter sets the direction, either `asc` or `desc`. The saved position is a `page` cursor, an opaque value from an earlier response's `next_page`, and it is valid only with the `order` under which it was created.

The job should store the cursor and its `order` together and resend both on every request. When the configured direction differs from the stored one, it drops the cursor and begins again without `page`. Not every list endpoint sorts, so `order` applies only to those that do.